Having just pasted in his server's URL and clicked through, a developer at a pet food brand is asked by his lead what is now live and what the starting values are.

Nothing is live yet. A new Inference hooks configuration in Claude Enterprise contacts the AI security server for checks only after **Enforce verdicts** is turned on. At the first save of the endpoint, the defaults are:

- **Mode**: **Allow the request**, which lets requests proceed uninspected when no verdict arrives
- **Prompt verdict timeout (ms)**: 5,000ms
- **Check prompts and tool calls**: on
- **Validate tool calls**: on
- **Check files** (beta): off
- **Send file content**: off

So once enforcement starts, prompts and tool calls are screened and uploads get no file check. An Owner or Primary owner can change any of these first.